Among Claude models that think adaptively by default, extended thinking with a token budget (`thinking.type` `"enabled"` in the Claude Messages API) is accepted by Claude Mythos Preview, which in turn refuses `"disabled"` with a 400 error. Switching thinking off through `{"type": "disabled"}` does work on Claude Sonnet 5, another adaptive-by-default model, though sending it `"enabled"` yields a 400 error. For Mythos Preview, `"adaptive"` remains the preferred type.